Nothing on the internet can connect to the identity server at an observatory, whose self-managed Kubernetes cluster issues tokens under a cluster-internal address. A night-log summarizer there needs those tokens accepted by the Claude API.

The `inline` mode of Workload Identity Federation (WIF) fits, because Anthropic makes no outbound request and uses `issuer_url` only for comparison with the JWT's `iss` claim. The public keys go into the issuer's `jwks` field:

```json
{ "type": "inline", "keys": [...] }
```

`keys` holds the JWK objects from the `keys` array of the JWKS (public key set) document, not the wrapper object around it. Air-gapped environments and teams wanting explicit control over key rotation use this mode too.

There is no automatic key refresh. When the identity provider rotates its signing keys, the issuer configuration must be updated with the new JWKS, or all token exchanges fail signature verification.